**What did one session change in agent memory?**

To see the snapshots tied to a single session in a Claude Managed Agents (beta) memory store, a developer filters the version history by `session_id`. The same history can be narrowed to one memory with `memory_id`, to one API key with `api_key_id`, to a kind of change with `operation`, or to a time window with `created_at_gte` and `created_at_lte`. Results arrive with the latest version at the top. The endpoint behind all of this is ListMemoryVersions:

```http
GET /v1/memory_stores/{memory_store_id}/memory_versions?session_id={session_id}
anthropic-beta: agent-memory-2026-07-22
```